**Q: What does the sample `meeting-notes` skill in the create-cowork-plugin templates actually produce, and where does it put the result?**

This sample skill, found among the create-cowork-plugin templates in Anthropic's knowledge-work-plugins repository, tells Claude to read the transcript file that the user provided and generate structured notes with five sections:

1. **Attendees:** all participants mentioned.
2. **Summary:** a 2-3 sentence overview of the meeting.
3. **Key Decisions:** a numbered list of the decisions made.
4. **Action Items:** a table with Owner, Task and Due Date columns.
5. **Open Questions:** anything unresolved.

Claude is instructed to write the notes to a new file, named after the transcript with `-notes` appended. The skill's description lists trigger phrases such as "create meeting notes" and "extract action items from this transcript".